**`169.254.20.10`, `169.254.10.10` or `169.254.10.11` is blocking sandbox startup**

When a self-hosted Claude Managed Agents sandbox in `closed` or `gateway` egress mode connects to one of these addresses on TCP port 53, it has found a DNS server on its Kubernetes node, and it won't start. The first address is NodeLocal DNSCache, which may respond at the cluster DNS address too. The other two are LocalDNS on Azure Kubernetes Service. Resolve it in two steps: switch off that DNS server, then bring `cma-values.yaml` in line by updating `gke.dns` if the file sets it.